A developer who searches the SDK for a way to turn on agent tokens (signed JWTs that name an agent to an MCP server) in self-hosted Claude Managed Agents will not find `auth` or `agent_token_header` there. One route is a plain JSON request. The other is to attach the field to the MCP server entry as an extra field. Some of the SDK pages for Python, TypeScript, Go, Java, PHP and Ruby show no extra field inside a list entry. In that case, put the field in the entry and send all of `mcp_servers` as the extra field.